An improvement to an agent's instructions can be reviewed, approved and merged through a standard pull request when those instructions live in a plain file, and agents are very good at updating such files. After the merge, the agent's next run picks up the change. This is how updates reach the inner (base) skill, which stores domain knowledge, in the skill-based self-improvement loop built by Warp, the AI-powered terminal company.